**Q: What does Claude's Scientific Problem Selection skill actually walk you through? Short list, please.**

The Scientific Problem Selection skill's workflow covers five activities:

1. Generating ideas through "intuition pumps," the skill's structured approach to ideation.
2. Assessing risk rigorously through assumption analysis.
3. Selecting appropriate success metrics.
4. Fixing parameters strategically.
5. Navigating decision trees when a project encounters adversity, which the workflow treats as inevitable.

Together these five carry a scientist from the first idea through the execution of the project, with the aim of choosing a high-impact problem. The workflow is based on Fischbach et al., 2024, and you can ask Claude for all of it or for one step alone.